**Q: Our triage answers live in a Google Doc that we edit often. What does it take for Claude Tag to read it?**

Two conditions must hold: an admin has connected the app that holds the document, and that connection's account can see the document. Once both are true, point at the doc from the **Channel instructions** field on the Slack channel's Configure page:

```text
Answer requests in this channel from the team's triage runbook: <link to the runbook doc>. Read it before answering. If a request isn't covered there, mention <your on-call person's handle> so they can pick it up.
```

Replace the two placeholders with your link and your on-call person's handle. Your team keeps editing the document where it already lives.